**`awsAuthRefresh` and `awsCredentialExport` in Claude Code on Amazon Bedrock**

`awsAuthRefresh` and `awsCredentialExport` are two settings that give Claude Code automatic credential refresh when it runs on Amazon Bedrock with AWS SSO or a corporate identity provider. Both go in the Claude Code settings file, and each one holds a command. Their trigger conditions differ. Claude Code runs `awsAuthRefresh` only after it detects expired AWS credentials, while it runs `awsCredentialExport` at session start and on each credential reload, even if the credentials in the AWS default credential provider chain remain valid.